**I'm rolling out Claude Desktop with Bedrock Mantle, and I'd rather not have the token sitting as a fixed value in the managed profile. Since Mantle is bearer-token only, am I stuck with that?**

You aren't. Claude Desktop on 3P (third-party inference) supports a credential helper for Amazon Bedrock Mantle when the token must not be stored statically. A credential helper is an executable that prints the bearer token to stdout at runtime, and you configure it with the key `inferenceCredentialHelper`. Authentication is still a bearer token; the difference is that the app gets it from your executable instead of from `inferenceBedrockBearerToken`. In the in-app configuration window, the matching choice is **Credential kind** set to **Helper script**.